**Letting users read from the first token**

How long a wait feels matters in a user-facing application as much as how long it lasts. If someone is watching the screen for a Claude API reply, text can appear as soon as the first token exists, even though the last token may arrive no sooner. The reply comes in as successive events, each holding the next bit of text or of a tool's input. This delivery mode is called streaming, and it is the recommended choice any time a person sees the reply come in.